**When a database migration outlives the code that requested it**

Say Claude's code asks your tool for a database migration that needs 20 minutes, and the code will wait only about 4. Marking the call as running, as async tools on the Claude Messages API allow for direct calls, isn't possible for a call from code. Close the call before the wait runs out, using a final `tool_result` that states the migration is still going, and let Claude fetch the outcome through a later tool call. This approach applies to programmatic tool calling, where the `tool_use` block's `caller` field names code execution.